For distributing an anonymous company teaser in a sell-side M&A process, the PDF is the version provided. It comes alongside a cleanly formatted one-page Word file (.docx), and a single-slide PowerPoint can optionally be added. These three formats are listed under Step 4, "Output", the final step of the teaser skill in the Investment Banking plugin that Anthropic publishes in its GitHub repository anthropics/financial-services.